The beta header `managed-agents-2026-04-01` belongs on requests that use multiagent orchestration in Claude Managed Agents. Multiagent orchestration lets the agent that a session runs coordinate with other agents, each working in its own isolated context. Beta headers open experimental features and new model capabilities before those join the standard API. The feature has beta status on every model, so the choice of model doesn't remove the need for the header.